A tax preparer's junior associate needs to add a trade that never showed up in a client's crypto records, correct another entry, and look closely at a third. Before trying this through an AI assistant, she wants to know which operations on transactions and rules are actually exposed.

The Summ connector on the Claude marketplace gives an assistant direct access to an account in Summ, a crypto tax reporting service. Its listed tools for transactions and rules include:

```
add_manual_transaction
edit_transaction
bulk_edit_transactions
inspect_transaction
get_transaction_merge_plan
get_filter_options
create_rule
list_summ_rules
```

Going by their names, `add_manual_transaction`, `edit_transaction` and `inspect_transaction` match her three jobs. The rest are `bulk_edit_transactions`, `get_transaction_merge_plan`, `get_filter_options`, and the two rule tools, `create_rule` and `list_summ_rules`. She makes her requests in plain language, since the connector is meant for asking rather than clicking.